In Claude Platform, fine-grained tool streaming removes the step in which the server buffers and validates a tool's input as JSON before sending it. The client instead gets each piece of the input while Claude is generating it. No model is excluded: the feature is available on every Claude model, including `claude-opus-5-6`, `claude-sonnet-5-6` and `claude-haiku-5-5`. Since the API validates nothing before delivery, the assembled input can be partial or invalid JSON, and the client should guard its parse.